**What info is on the Claude for Government Account tab?**

The Account tab in Claude for Government lists four fields, all read-only:

- **Email** is the address you sign in with, taken from your agency's directory.
- **Organization** is the organization you belong to within your agency's tenant.
- **Role** is what you are allowed to manage: User, Owner, or Primary Owner.
- **Seat tier** sets how much Claude usage you get and which Claude models you are allowed to use.

Role and Seat tier answer different questions. Role covers administration, and Seat tier covers your use of Claude itself. The usage allowance that comes with your seat tier appears on the separate Usage tab.